Marta maintains the proxy that her university's research computing group uses for Claude models. She is deciding whether staff should get their model choices from the proxy automatically, or whether she will have to write the choices down somewhere herself.

With Claude Desktop on third-party (3P) connected to a self-hosted LLM gateway, the answer depends on one optional endpoint, `GET /v1/models`. If the gateway implements it, Claude Desktop discovers the available models by calling it. If the gateway doesn't, the app can still use the gateway, but the administrator lists the models in the configuration, under the `inferenceModels` setting, with the full model IDs that the gateway accepts. Marta can therefore either add the endpoint to her proxy or skip it and maintain the list. The endpoint she can't skip is `POST /v1/messages` with streaming and tool use.